**`--setting-sources user` combined with `--add-dir`**

`--setting-sources user` limits a Claude Code session to the `user` setting source, and that affects directories passed with `--add-dir`. With this command, Claude Code reads neither `.claude/settings.json` nor `.claude/settings.local.json` in `./shared`:

```shell
claude --setting-sources user --add-dir ./shared
```

To load a plugin enabled there, widen the list to match the file that holds the `true` in `enabledPlugins`. Use `--setting-sources user,project` for `settings.json`, and use `--setting-sources user,project,local` for `settings.local.json`.